The two values of `prefix_mismatch_behavior`, `"error"` and `"drop_block"`, tell the Claude API how to treat a thinking block that fails the prefix check, the comparison that models with preserved thinking (Claude Fable 5.1, for one) make between returned thinking and its conversation. `"error"` rejects the request with a 400 and fits tests. `"drop_block"` removes the block so the request succeeds, which can serve production. The field lives at `thinking.block_binding` and needs its own beta header, added to the compaction header when you compact. In Python:

```python
BETAS = ["compact-2026-09-04", "thinking-binding-controls-2026-08-01"]
THINKING = {
    "type": "adaptive",
    "block_binding": {"prefix_mismatch_behavior": "error"},
}
```